An Electron client that needs a token for the Zoom Meeting SDK gets it from a server-side component, and the token goes back to a client session that is authenticated. That server takes in meeting context inputs and produces a Meeting SDK JWT (JSON Web Token) with a short lifetime. These duties make up the backend role in the Electron authentication pattern of the partner-built Zoom plugin, in Anthropic's knowledge-work-plugins repository.